**The `SessionStore` conformance suite**

`examples/session-stores/shared/conformance.ts` in the Claude Agent SDK's TypeScript repository is a behavioral test suite of 14 contracts for `SessionStore` adapters, the backends that hold session transcripts. The S3, Redis and Postgres reference adapters all pass it, and it serves to validate an adapter that you copied or wrote yourself. It runs under bun:test, Vitest, Jest or node:test once you pass in the runner's `test` function. The suite proves correctness, not resilience, so load-test the adapter at your expected throughput as well.